Changing a cart through the hosted shopping agent in `anthropics/commerce-agents` is subject to conditions that differ by operation. Removing an item is permitted on provenance (the record the server keeps for each connection) or on cart membership. Updating an item accepts either of those grounds and adds a cap. Adding an item is gated on provenance and is also capped. storefront-mcp-server applies these gates to `remove_from_cart`, `update_cart_item` and `add_to_cart` respectively.